The import from Claude for Government Web, the web app, has a version requirement and a disk space requirement. Claude Desktop must be on version 4.29.0 or later: update the app and restart it, or ask your IT administrator to do the update. The computer also needs room for the imported data, so plan for 10 GB of free disk space.